**A shortcut that loads more than expected**

A freelance web developer stopped pasting code into Claude Code to cut his token use and began marking every file he mentions with an at sign. His context window, the maximum text the model can consider at once, still fills quickly, and he wonders why.

In Claude Code, the @ prefix on a file path injects the whole file into context, together with its `CLAUDE.md` tree (`CLAUDE.md` files hold project notes for Claude). A bare path lets Claude open the file and read selectively instead. The two forms look almost the same:

```text
look at the validateToken function in @src/auth.ts
```

```text
look at the validateToken function in src/auth.ts
```

The first version loads the entire file and its `CLAUDE.md` tree. When saving tokens is the goal, he should write the second version, without the @.